**Link first, align second, sync last: closing an ERP item in TRES**

Closing an invoice or bill against a ledger transaction can involve up to three writes, and only the first is unconditional once the user confirms. Linking the records through `matchApAr` always happens. Adjusting the transaction's fiat value through `setManualFiatValue` follows only when the user agreed to that alignment. Sending the entry to the connected ERP through `syncSpecificTransactions` comes last and only after Claude asks. Claude reports the outcome of every call. This sequence is prescribed by `tres-invoice-bill-matching`, a skill in the TRES Finance plugin for Claude Code.